A DevOps engineer spent months tuning the rules that guard his company's main branches. Now an AI reviewer is being considered, and he asks two things: must those rules be rebuilt, and can busy and quiet projects be configured differently?

With Anthropic's Claude Ship, which reviews, fixes, and makes approval decisions on pull requests, the rules can stay. Claude Ship works with a team's existing branch protection and required checks, so teams keep the tools they have.

Each repository also gets the settings it needs. Admins choose the review level, which is Quick, Standard, or Deep. They choose when reviews run, and they configure spend limits. A team can begin with one repository, pick a level and review timing, and set a monthly spend limit before going further.